Access Transparency records Anthropic personnel access to the data that it covers, and it can't be turned off once it is on. Two steps in an Enterprise Frontier Safeguards (EFS, beta) setup on Claude Platform can turn it on permanently: attaching a customer-managed key and using customer-owned storage. The key has a further side effect, since it turns off some features. Of the three planning steps (access, key and storage), only the customer-managed key is optional.